The legislature has changed an eligibility rule, and a benefits program manager asks why a small update makes the engineers nervous. He also wonders why the status portal he requested has not been started.

Anthropic's page for the webinar "Claude Code for State and Local Governments" describes both problems and ties them together. According to Anthropic, every mandated rule change to an agency's legacy system is a risk, because nobody is sure what else the change touches. The teams that carry that risk are also responsible for new digital services: online applications, status portals and public dashboards. Those projects sit in the backlog, the page says, while the legacy estate (the agency's stock of older systems) absorbs every available hour. The webinar's demo includes a policy change made on a real benefits app with Claude Code, Anthropic's agentic coding tool.